**Why folder and network limits may not bind shell commands**

On a Windows device, a shell command in a Code session (the embedded Claude Code interface of Claude Desktop on third-party, or 3P) runs without the isolation that enforces configured folder and network limits. Certain other machines and configurations share this gap. A Linux device or Linux SSH host calls for an extra step, which is checking for and installing two packages. All of this follows from how the limits are delivered: they get to shell commands only by way of the sandbox.